# Glossary: five credentials for administering an Anthropic organization

The Admin API, under `https://api.anthropic.com/v1/organizations/*`, manages an Anthropic organization. Each entry below names a credential that developers meet around it and states what that credential reaches.

**Admin API key.** A key that begins with `sk-ant-admin`, created in the Claude Console by an organization admin. It is accepted by most Admin API endpoints, and it is the credential that the Compliance API's Activity Feed takes. The Messages API does not accept it.

**Organization-scoped API key.** An API key scoped to the organization and linked to a user or a service account. Like an Admin API key, it covers most Admin API endpoints.

**Workspace-scoped API key.** An API key scoped to a workspace. Among the `/v1/organizations/*` endpoints, `GET /v1/organizations/me` is the only one where it works.

**`org:admin` OAuth token.** A bearer token that covers nearly all Admin API endpoints of a Console organization, including those that reject API keys. The Compliance API's Activity Feed lies outside its coverage. When `org:admin` is the token's only scope, the token doesn't work on the Messages API either.

**Scoped claude.ai key.** The credential that a Claude Enterprise organization uses for the Claude Enterprise Analytics API (`.analytics`), RBAC groups and roles (`.rbac_groups`, `.rbac_roles`) and spend limits (`.spend_limits`), all found under `client.beta.organization` in current SDK releases. The organization's primary owner creates it in claude.ai with scopes that match the endpoints; reading custom roles uses `read:members`. Claude Enterprise organizations use this key for those endpoints, not an `sk-ant-admin` key. One exception concerns Console organizations: an early-access preview lets some of them set, read, list and delete spend limits on their organization and workspaces with their admin credential.